Halfway through rewriting a grant-proposal editor for nonprofits, a developer stalls. The app runs on Claude Opus 4.5, two successors are on offer, and she fears that each one needs a separate migration plan.

Anthropic's November 23, 2026 deprecation notice for Claude Opus 4.5 gave an order of preference. The first choice is Claude Opus 5.6 (`claude-opus-5-6`). That model has a data retention requirement, and an organization that can't meet it should move to Claude Opus 5.5 (`claude-opus-5-5`) instead.

The work largely overlaps. The Claude Opus 5.6 migration guide lists what to change, and most of those changes, though not all, also apply to Claude Opus 5.5. She can start from that guide, check the retention requirement to settle the model ID, and finish before Claude Opus 4.5 retires on the Claude API on January 22, 2027.